**I left `tunnel.id` empty so the chart created my MCP tunnel. Won't every upgrade now spawn another tunnel, since the value is still blank?**

No. In the Anthropic Helm chart for MCP tunnels on Claude Platform (research preview, chart 2.1.0), the setup component is the part that provisions the tunnel and credentials under programmatic access. When it creates a tunnel at install, it records the tunnel ID in the `mcp-tunnel` Secret. Any later run of the setup component, whether during an upgrade or a tunnel token rotation, picks up that stored ID and reuses it. It never creates a second tunnel, so you can leave `tunnel.id` empty across upgrades and rotations.